A review by Claude Code's Code Review can go ahead with none of a repository's `REVIEW.md` instruction files, skipping the root one and the subdirectory ones alike. The reason given in that case is branch protection that could not be confirmed. On the GitHub pull request, the **Claude Code Review** check run signals it with a message containing "were not applied to this review: branch protection could not be confirmed".